**When the system clock jumps forward during an MCP connection**

A computer that goes to sleep, or has its clock moved ahead, while Claude Code is connecting to an MCP (Model Context Protocol) server can leave that connection timed out. Claude Code notices the forward jump but has no way to know which of the two events caused it. From v2.1.307 on, it therefore mentions both: `MCP server "<name>" connection timed out. Your computer went to sleep or its clock changed while connecting.`